Ibrahim's deployment tool prints "bad key" for every refused request, which is little help to the colleague whose attempt to add a network rule just came back with HTTP 403. On Create Bundle Domain, the beta Claude API endpoint `POST /v1/organizations/claude_tag/bundles/{bundle_id}/domains` that adds an allow or block rule to a Claude Tag Bundle, a 403 can carry any of five codes:

- `api_key_scope_missing`
- `claude_tag_writes_not_enabled`
- `compliance_configuration_restricted`
- `organization_level_scoped_api_key_required`
- `remote_sessions_not_enabled`

The code arrives in the response body as the value of `error.details.error_code`. Ibrahim should have his tool print that value, so that the colleague can see which of the five cases applies. He also needs a fallback branch, because the endpoint can return the general HTTP errors of the Claude API as well as these specific ones.